Staying signed in while Claude works in a browser separate from the user's own is handled by carrying logins across one site at a time. Firefox serves as a login origin on macOS, Windows, and Linux, while Chrome and Edge are options on macOS. Banking, email, and single sign-on sites are excluded unless the user decides to add them. This is how logins reach the built-in browser in Claude Cowork.